To build a Windows app against the Zoom Meeting SDK, Visual Studio has to be pointed at the SDK's headers, its link libraries and its runtime folder. Headers are found by setting Include Directories to `...\h`, and link libraries by setting Library Directories to `...\lib`; both fields sit under Configuration Properties → VC++ Directories. Build output goes to `...\bin` through Output Directory, under Configuration Properties → General. These values come from the Zoom plugin's deployment guide in Anthropic's knowledge-work-plugins repository, written for Zoom Windows Meeting SDK v6.7.2.26830.